Before promising her developers automated tracking of who must sign off on pull requests, IT administrator Helen wants to confirm that her company's Claude plan, GitHub setup and organization settings qualify.

The feature is Claude Approvals, and she has three things to check. First, the plan: Approvals is in public beta for Claude organizations on Team and Enterprise plans, as part of Claude Ship. Second, the host: it works on github.com, including GitHub Enterprise Cloud. Third, the organization's compliance settings, which limit who can use it.

Approvals is not available with Zero Data Retention enabled, with the HIPAA configuration applied, or with customer-managed encryption keys (CMEK). Organizations with FERPA or Access Transparency settings can't start Approvals. Helen should go through these points before anyone adds a policy file, the repository file holding the approval rules.